**How to switch the prior-auth skill to Strict Mode**

The Prior Authorization Review Skill, published in Anthropic's anthropics/healthcare GitHub repository, takes its decision rules from `references/rubric.md`. That file defines how APPROVE, PENDING and DENY recommendations are generated, and it directs Claude to read it before any decision in order to understand the current policy. Changing the policy therefore means editing this file.

Out of the box the file sets Lenient Mode, which aims to ask for more information rather than deny and to approve only clearly supported requests. An organization that wants certain requests automatically denied instead of pended can enable Strict Mode in two edits.

**1. Edit the Action column of the decision table.** Replace PENDING with DENY in these places:

- Provider NPI not verified
- Invalid codes
- Required criteria NOT_MET

**2. Update Step 3 of "How to Apply These Rules".** The rubric supplies this text for the update:

```
If provider not verified → DENY
If any codes invalid → DENY
If required criteria NOT_MET → DENY (only use PENDING for INSUFFICIENT)
```

The parenthetical in the last line separates two criterion ratings. A required criterion rated NOT_MET now leads to DENY, while one rated INSUFFICIENT still leads to PENDING.

Enabling Strict Mode changes what the skill recommends, and the README's disclaimers describe every output as a draft. All AI-generated recommendations need review and confirmation by appropriate professionals before they become final decisions, and the payer organization stays fully responsible for those decisions.